A single project sometimes turns up under two separate IDs in a report by project from Claude Platform's Usage and Cost Analytics API (in beta with the `analytics-usage-cost-2026-08-24` header). Comparing the IDs across the rows identifies this case: they differ, whereas rows split by period or by tag value share one ID. The reason for differing IDs is that the project was upgraded, after which reports can show it with a `claude_proj_` ID as well as a `chan_` ID.